In Google Cloud IAM, `roles/claude.viewer` appears under the display name Claude Viewer. For Claude Models on Google Cloud (Anthropic managed), it is the read-only predefined role, holding each `get` permission and each `list` permission on workspace resources. Its reach includes data as well as metadata, since the holder can download files and read the results of message batches. Sending messages and counting tokens are outside the role.